A hobbyist building a chat widget for his chess club's website prints the `content` field of Claude's reply straight onto the page, and visitors see brackets and braces around the greeting. The cause is the shape of a Claude Messages API (`POST /v1/messages`) response: the generated reply arrives in `content` as an array of blocks, where each block is a JSON object.

Anthropic's example response from `claude-opus-5-5` holds a single text block:

```json
"content": [
  {
    "citations": null,
    "text": "Hi! My name is Claude.",
    "type": "text"
  }
]
```

To show only the words, he should loop over the `content` array, pick the blocks whose `type` is `"text"`, and display each one's `text` value. For this example the widget would then show "Hi! My name is Claude." The same block also carries a `citations` field, which is `null` here.